**Markdown fields in Linear's GraphQL API**

`Issue.description`, `Comment.body`, `Document.content` and `ProjectUpdate.body` are all Markdown fields in the Linear GraphQL API. Linear additionally stores a `descriptionState` in ProseMirror form. The advice given by the `linear-api` skill's reference, in Anthropic's claude-tag-plugins repository, is to write Markdown and let Linear do the conversion, so a caller supplies Markdown text for issues, comments, documents and project updates alike.